**400 codes on the RBAC group default managed settings update: full list?**

For `POST /v1/organizations/claude_code/managed_settings/rbac_group_default`, the endpoint that writes the default Claude Code managed settings, five specific error codes come with HTTP status 400:

- `cmek_feature_unsupported`
- `cmek_key_disabled`
- `request_body_timeout`
- `settings_document_limit_exceeded`
- `settings_history_limit_exceeded`

Each one arrives as the value of `error.details.error_code` in the response body, so branch on that field after you see the 400. These are the endpoint's own codes, and the general Claude API HTTP errors can also be returned. The call is part of the Claude Code Managed Settings API, a beta limited to Claude Enterprise organizations.